A keynote speaker has just moved to the afternoon, and the organizer using a conference scheduling app wants to tell Claude without scrapping the three-day program it is still assembling.

In Claude Managed Agents (beta), the program is an outcome, meaning a goal that the agent revises until a grader's rubric is met. A client may send `user.message` events mid-outcome to nudge direction. This steering is optional, since the agent keeps working without it.

Two session states refuse the note. When the session is waiting on the client (`stop_reason: requires_action`) or paused at its budget (`budget_reached`), only settle events are accepted and a steering `user.message` returns a 400. One exception applies: with async tools, the steering message is usually accepted at `requires_action`. Since that is usual rather than guaranteed, the app should still handle the 400 and hold the organizer's note until the session leaves that state.